**I run Arch on my desktop and a different Linux distro on my work machine. I assumed I could grab the jdtls server from a package manager on both. Is that how it works?**

Only the Arch machine has a package route in the plugin's instructions. For Arch Linux, the README of the jdtls-lsp plugin for Claude Code installs the Eclipse JDT.LS Java language server from the AUR, the Arch User Repository:

```bash
yay -S jdtls
```

For other Linux distributions, the README says that manual installation is required. On the work machine, that means downloading JDT.LS from the Eclipse releases, extracting it to a directory, and creating a wrapper script named `jdtls` in your PATH.